**Tier axis and effort axis: unequal evidence for quality**

The tier axis of a Claude model × effort grid is the one that the staircase walk, a stepwise search for the cheapest passing configuration, relies on for quality. At fixed effort, the higher tier scored better in every measured pair. The effort axis is less dependable: holding the model constant, more effort is only weakly monotone in quality, meaning that a higher notch does not reliably score higher. For that reason the walk never counts on an effort increase to raise quality.